**Can members share Claude projects, and with the whole organization?**

Sharing a project and opening it to everyone in the organization are governed by different admin settings, "Share projects" and "Public projects". An integration that needs the state currently enforced for each can request `GET /v1/compliance/organizations/{organization_id}/settings` from the Claude Compliance API. Sharing with everyone in the organization is found under `public_projects_enabled`, and project sharing in general is found under `project_sharing_enabled`.